Elena works in Claude Code on a Mac and prefers Claude's replies as plain text, without bold markers or inline code backticks.

A MessageDisplay hook rewrites assistant text as it renders. On macOS or Linux, she registers a command hook in her settings file:

```json
{
  "hooks": {
    "MessageDisplay": [
      {
        "hooks": [
          {
            "type": "command",
            "command": "${CLAUDE_PROJECT_DIR}/.claude/hooks/plain-display.sh",
            "args": []
          }
        ]
      }
    ]
  }
}
```

She saves this script as `.claude/hooks/plain-display.sh` in her project and makes it executable with `chmod +x`:

```bash
#!/bin/bash
jq '{hookSpecificOutput: {hookEventName: "MessageDisplay", displayContent: (.delta | gsub("\\*\\*"; "") | gsub("`"; ""))}}'
```

The script reads each batch from stdin, removes `**` and backticks from `delta`, the batch's new text, and returns the result as `displayContent`. A batch without markdown comes through unchanged. The script needs `jq`; if it fails, Claude Code displays the original text.